Rerouting requests is the last of three steps when a platform on Claude Platform takes a customer off Enterprise Frontier Safeguards (EFS). Refusals are checked first: after a customer's approval ends, the workspace without EFS can turn their requests down too, so the platform looks at how to serve customers without EFS. Next comes a question to the customer, needed when they hold their own bucket. Once both are done, the requests are redirected, which completes the procedure known as moving a customer's traffic off EFS.